**From prompt to PowerPoint on disk: what happens in between**

*I'm sketching a slide-generation feature for my team lead and haven't written any code yet. Could someone walk me through how a deck made by an Agent Skill travels from Claude to our server?*

There are four stages when you use Agent Skills through the Claude Messages API:

1. The Skill (here Anthropic's `pptx` Skill) creates the file while running in the code execution environment.
2. The response includes one `file_id` for every file created. These IDs sit inside the code-execution tool result blocks.
3. Your code passes each `file_id` to the Files API to download the content.
4. Your code saves the deck locally or processes it further.

Stages three and four belong to your application. The original request also needs the code execution tool in its `tools` array, since Skills require it.